Version 19.28495.1 of the Claude desktop app is the minimum for members who start a Cowork task with Claude Science (beta) in an organization with zero data retention for Claude Code. Before that task, each member finds the **Claude Science** entry under **Plugins** or **Customize** in the sidebar and adds it, a step they skip if an Owner already installed it. The Owner's earlier work makes this possible: confirming Cowork is on, choosing **Set up** under **Organization settings > Claude Science**, and enabling **Members' computers**. Zero data retention doesn't cover Cowork sessions. Organizations with HIPAA compliance enabled, or a customer-managed key on just some workspaces, can't use this route.